**What you control and what Anthropic changes for you**

A linked cloud account is an AWS account, a Google Cloud project, or an Azure subscription that has been verified in Anthropic's Verification Portal. Three things about it can change after setup, and they differ in who can make the change.

| What changes | Who makes the change |
|---|---|
| Verification access in your cloud | You, at any time |
| The account-use answer | Anthropic support |
| The link and its organization | Your account team or Anthropic support |

**Verification access** is the permission that your cloud admin grants so that Anthropic can verify the account. It stays in your hands. The account's page in the portal has a **How to revoke** entry that explains the removal. Revoking leaves the link in place, at one cost: for an AWS account or a Google Cloud project, refreshing the linked account is unavailable until you restore the access.

**The account-use answer** is your choice between **Internal use** and **Customer use**, which the portal can request while you link an AWS account or a Google Cloud project. Certain access levels work only when the answer is **Internal use**. Since only Anthropic support can alter a submitted answer, work out the accurate one before you reach the question.

**The link** ties the cloud account to the Anthropic organization that you were signed in to. You can neither undo it nor transfer it to a different organization yourself, and removing verification access is not a way around that. Either request goes to your account team or Anthropic support. The current organization's name appears at the bottom of the portal's sidebar, so read it before you click **Link account**.